**Why a mid-stream Claude refusal was or wasn't retried**

Once a Claude stream has produced output, whether a refusal gets retried depends on the fallback credit token. With no token, the refusal reaches the caller. A streamed refusal that does carry a token goes to the next listed fallback model. This holds in every SDK with the beta client-side refusal fallback middleware: Python, TypeScript, C#, Go, Java, PHP, and Ruby. An empty `betas` list, in the SDKs that offer that option, leaves refusals without a token.